Delete RBAC Group Claude Code Managed Settings, an endpoint of the beta Claude Code Managed Settings API for Claude Enterprise organizations, has four specific error codes, each given in `error.details.error_code`:

- `cmek_key_disabled`, with HTTP status 400
- `settings_history_limit_exceeded`, with HTTP status 400
- `sandbox_egress_restricted`, with HTTP status 403
- `rbac_group_managed_settings_not_found`, with HTTP status 404

General HTTP errors remain possible alongside these four codes.